The `list` method under `client.beta.organization.analytics.cost` is the Python SDK call for a cost report by claude.ai project and project tag (a label set on a project). This beta Usage and Cost Analytics API report is limited to Claude Enterprise organizations. The call takes `starting_at`, `ending_at`, `group_by` and `limit`.

```python
client = anthropic.Anthropic()

rows = client.beta.organization.analytics.cost.list(
    starting_at="2026-11-01T00:00:00Z",
    ending_at="2026-12-01T00:00:00Z",
    group_by=["claude_project_id", "tags.claude_project[cost_code]"],
    limit=1000,
)

for row in rows:
    print(row.cost.amount)
```

Because the SDK requests each page on its own, the loop reaches every row.